# Code Review: An Action That Updates UI State

This review concerns a TypeScript action handler for the email agent demo in anthropics/claude-agent-sdk-demos. Actions and listeners run on the backend and reach persistent UI state through their context: `context.uiState.get<T>(stateId)` reads it, and `context.uiState.set(stateId, newState)` sets or updates it. Both calls are awaited.

The submitted body:

```typescript
const state = await context.uiState.get<any>('my_state');
state.items.push({ id: `item_${Date.now()}`, name: params.name });
state.count++;
await context.uiState.set('my_state', state);
```

**Typing.** `any` discards type safety. The demo's best practices call for a TypeScript interface describing the state.

**Mutation.** The code edits the object in place. Updates should be immutable, always replacing the entire state object.

**Defaults.** If no state comes back, `state.items` fails. Sensible defaults belong in the template's `initialState`, and the handler can fall back to the same values.

**Errors and logging.** State operations should always be wrapped in try-catch, with `context.log()` used for debugging.

The revised body:

```typescript
interface MyState {
  items: Array<{ id: string; name: string }>;
  count: number;
}

const stateId = 'my_state';
try {
  const current =
    (await context.uiState.get<MyState>(stateId)) ?? { items: [], count: 0 };
  await context.uiState.set(stateId, {
    items: [...current.items, { id: `item_${Date.now()}`, name: params.name }],
    count: current.count + 1
  });
} catch (error) {
  context.log(`Update of ${stateId} failed: ${error}`);
  throw error;
}
```

**Shape.** `MyState` is flat, with one list and one number, which matches the advice to avoid deeply nested structures.

**Naming.** If the handler returns a component to render, its component ID should be descriptive and unique. The bundled Task Board uses `task_board`.